A developer running a pet-insurance chatbot on the Claude API noticed that her eval failures kept mentioning dachshunds and back surgery. She added a line about dachshund spinal claims to the system prompt. Scores rose on the cases she had read and stayed flat on the rest.

She was hill-climbing: running an eval, reading failures, changing the app and rerunning. The cases she read form the train split; the unread ones form the held-out test split. Pasting specific nouns or phrases from train cases into the prompt is the fastest route to an overfit change, one that helps train and does nothing held-out.

A proposed change should describe the failure behavior rather than the failure content. If the bot skipped checking breed-related exclusions before quoting coverage, the new rule should require that check for every claim, with no mention of dachshunds.